Total Claude Code cost can be read from Prometheus with `sum(claude_code_cost_usage_USD_total)`. For token counts, a single metric serves both directions and the `type` label separates them: `sum(claude_code_token_usage_tokens_total{type="input"})` returns input tokens, while `sum(claude_code_token_usage_tokens_total{type="output"})` returns output tokens. These three queries supply the live data for the automated report in `fetch-claude-metrics.sh`, the example script of the ROI guide in the anthropics/claude-code-monitoring-guide repository.